**Do skills in subfolders load in Claude Code?**

*Our monorepo has a `.claude/skills` folder at the root and another inside one package. Both contain a skill called `deploy`. Does the nested folder get picked up, and which `deploy` do I end up with?*

You get both. Since Claude Code 2.1.178 (June 15, 2026), skills in nested `.claude/skills` directories load when work is being done on files in that part of the tree. When a nested skill's name clashes with another, the nested one appears in this form:

```
<dir>:<name>
```

So the package's `deploy` shows up prefixed with its directory, and the two skills stay available side by side.